Punch lists on a construction-site app are terse bullets: "north stairwell, handrail loose," "unit 4B, repaint trim." The developer sends each list to Claude as plain text and asks what remains open. The supporting references don't line up with the bullets, because the bullets aren't sentences.

The citations feature of the Claude API returns the passages behind each claim, and the pieces it can point to depend on the document type. By default, plain text and PDF documents are split into sentences automatically. That suits prose but gives no control over the boundaries.

A custom content document is the alternative when granularity matters, as with bullet points or transcripts. The developer supplies a list of content blocks, and the API uses them as they are, with no further chunking. With one punch-list item per block and `citations.enabled=true` on the document, references fall on whole items.